**My rule of thumb is 750k words per million tokens on Claude. Can I keep using it to size documents for a 1M context window?**

Only for older models. The figure of about 750k words in 1M tokens applies to Claude models that predate the current tokenizer. That tokenizer, which determines how text is divided into tokens, arrived with Claude Opus 4.7, and on it 1M tokens holds roughly 555k words, or about 2.5M Unicode characters. A 700k-word collection that your old estimate says would fit is therefore too big for 1M tokens on the current tokenizer. Both figures are approximations, so leave yourself some margin.